**Orchestration patterns and path names live in different places**

When building a Zoom Meetings integration with the partner-built Zoom plugin from Anthropic's anthropics/knowledge-work-plugins repository, two needs lead to two locations in the rest-api skill. For orchestration patterns, go to the `../examples/` folder, keeping in mind that the path names shown there are not canonical. For discovering which endpoints exist and taking inventory of them, go to the Zoom Meetings API reference file, `references/meetings.md`.